Redeeming a fallback credit token, which a refusal can carry for your own retry, has caveats under the Claude API's server-side fallback beta when structured outputs or strict tool use are involved and the requested or a fallback model is later than Claude 5.5. A refusal that follows output that didn't match the schema can be returned without another attempt, streaming or not. After a mismatched tool call there is no token. After mismatched JSON output, redemption can return a 400 error. Resend without the token if no server tool ran. Otherwise return the error to your caller, since retrying runs and bills the tool again.